Kenji, a build engineer, is reviewing a teammate's deployment of the Claude Customer Support Agent quickstart (anthropics/claude-quickstarts) to AWS Amplify. He wants to know in what order things happen and how the keys reach the app's `.env` file.

The Amplify YAML file, marked `version: 1`, splits the work into two phases. The preBuild phase runs `npm ci --cache .npm --prefer-offline`. The build phase runs the Next.js build first with `npm run build`, and then appends four variables to `.env`:

```yaml
version: 1
frontend:
  phases:
    preBuild:
      commands:
        - npm ci --cache .npm --prefer-offline
    build:
      commands:
        - npm run build # Next.js build runs first
        - echo "ANTHROPIC_API_KEY=$ANTHROPIC_API_KEY" >> .env
        - echo "KNOWLEDGE_BASE_ID=$KNOWLEDGE_BASE_ID" >> .env
        - echo "BAWS_ACCESS_KEY_ID=$BAWS_ACCESS_KEY_ID" >> .env
        - echo "BAWS_SECRET_ACCESS_KEY=$BAWS_SECRET_ACCESS_KEY" >> .env
```

Kenji can therefore confirm that `ANTHROPIC_API_KEY`, `KNOWLEDGE_BASE_ID`, `BAWS_ACCESS_KEY_ID` and `BAWS_SECRET_ACCESS_KEY` are written only after the build command has run.